Tessera AI's agents remediate custom code and integrations as part of a migration, according to its Claude Marketplace listing. The stated purpose is that mission-critical functions survive the cutover to the migrated systems. Tessera, an enterprise transformation platform powered by Claude, places this capability under the heading "Keep the business running."